While reading outbound traffic logs for a parking-garage payment kiosk's backend, an operations engineer finds calls to a host she doesn't recognize. She wants to confirm that they come from the feature that answers drivers' questions with Claude.

That backend uses Claude Platform on AWS, the Anthropic-operated access to the Claude API through AWS, and its endpoints follow one pattern:

```
https://aws-external-anthropic.{region}.api.aws/v1/...
```

The `{region}` part is the AWS region that the client was configured with, through `AWS_REGION` or a constructor argument. A host that matches this shape is the Claude Platform on AWS endpoint for that region. The requests are signed with SigV4, the AWS request-signing scheme, under the service name `aws-external-anthropic`. She can therefore look for the same string in two places: at the start of the hostname and as the signing service name.